The 20260318 web fetch and support tools gained API support in Anthropic's command-line tool on 2026-06-30, and so did the model `claude-sonnet-5`. Two releases of the anthropics/anthropic-cli project carry that date. These additions shipped in `ant` CLI 1.13.0, while 1.14.0 brought Managed Agents features such as event delta streaming.